Claude Opus 5 accepts both forms of computer use, the earlier `computer_20251124` tool and the computer toolset `computer_toolset_20260801`, though not together in one request. That makes it the model on which to test a migration toward Claude Opus 5.5, which takes only the toolset on the Claude API and Google Cloud (Amazon Bedrock still accepts the earlier tool). The move is a breaking change in two places: the request that declares the tool, and the agent loop that executes Claude's actions and returns results.